In a skill under a Claude Code plugin's `skills/` subdirectory, the frontmatter `name` replaces only the last segment of the command, and the plugin prefix stays in place. `my-plugin/skills/review/SKILL.md` is `/my-plugin:review` by default, using the directory name. With this frontmatter line it becomes `/my-plugin:fancy`:

```yaml
name: fancy
```

The bare form `/fancy`, without the plugin namespace, also invokes the skill unless another command already uses that name.